The `plugin_installation_setting_deleted` object confirms a removed installation setting in the Claude Enterprise Plugins API. It has no `id`. Instead it carries the composite key, the pair `plugin_id` and `target`. A removal for a group produces this body:

```json
{
  "type": "plugin_installation_setting_deleted",
  "plugin_id": "plugin_01Hq3vX8kZcN2mB7pR4tY9wL",
  "target": { "type": "rbac_group", "rbac_group_id": "rbac_group_01F3xQqQzXyWvUtSrQpOnMlK" }
}
```

When the organization-wide setting was the one removed, `target` is `{"type": "organization"}`.